**Q: Claude Design has its own separate usage allowance, apart from my chats and Claude Code, doesn't it?**

No. Claude Design now shares usage limits with the rest of your work with Claude, including Claude Code. Anthropic announced the change in its article "Claude Design now stays on brand for daily work." The company said that with shared limits most people will get much more headroom to create, and that people who hit limits will do so less often. Anthropic's claim about extra headroom covers "most people," so it is not stated for every user.